**Adding Claude API support to a TypeScript project**

To send requests to Claude from TypeScript, a project needs Anthropic's SDK, which supplies the client and its `messages.create` function. The SDK is added through npm, under the name `@anthropic-ai/sdk`:

```bash
npm install @anthropic-ai/sdk
```

That same name appears again in the import statement at the top of a script, `import Anthropic from "@anthropic-ai/sdk";`. An API key from platform.claude.com is also required before a call to the Claude API can be made.